**Why is there no output style menu in the Claude Code Desktop app?**

*In the terminal I type `/config` and pick a style. I tried that in the Desktop app and landed in a settings screen. What am I missing?*

The Desktop app treats `/config` differently. Running it there opens **Settings > Code** or **Settings > Claude Code**, not the menu you know from the terminal. To choose an output style, meaning the instructions for Claude's role, tone, and response format, set the `outputStyle` field in a settings file. One option is `.claude/settings.local.json`, the same file the terminal menu writes:

```json
{
  "outputStyle": "Explanatory"
}
```

Match the letter case of the style's name in that field.